**Design note: a capacity dashboard built from Claude API response headers**

*Goal.* Record rate limit state from every Claude API response, so that operators see enforced limits, current usage and reset times.

*Header families.* Each family has three members, suffixed `-limit`, `-remaining` and `-reset`.

| Prefix | What it tracks |
| --- | --- |
| `anthropic-ratelimit-requests` | Requests |
| `anthropic-ratelimit-input-tokens` | Input tokens |
| `anthropic-ratelimit-output-tokens` | Output tokens |
| `anthropic-priority-input-tokens` | Priority Tier input tokens (Priority Tier only) |
| `anthropic-priority-output-tokens` | Priority Tier output tokens (Priority Tier only) |

In all five, `-limit` is the most allowed within any rate limit period, `-remaining` is what is left before rate limiting begins, and `-reset` is when the limit is fully replenished.

*Storage.* Parse every `-reset` value as an RFC 3339 time. Label token `-remaining` values as approximate, because the API rounds them to the nearest thousand. Make the `anthropic-priority-*` columns optional, as those six headers are for Priority Tier only.

*Grouping.* Store `anthropic-workspace-id` with each row. It names the workspace that the API key or access token resolved to, letting the dashboard attribute each request to the workspace it counted against.

*Left to the Console.* The Claude Console's Usage page already charts hourly peaks. Its "Rate Limit - Input Tokens" chart shows the hourly maximum uncached input tokens per minute, the current input limit per minute and the cache rate, meaning the share of input tokens read from the cache. Its "Rate Limit - Output Tokens" chart shows the hourly maximum output tokens per minute against the current output limit per minute.